A Claude apps gateway older than version 2.1.295 fails to start if a policy's `desktop:` block holds one of the two keys that Claude Desktop 6.28899.2 introduced on 2026-11-19. A newer gateway does start: it issues a warning that it cannot check the key, then passes the key along unchanged. That `desktop:` block was the place the release notes named for both settings on a gateway, using their own names, `autoModeRules` for Auto mode rules and `sshHostSandboxUnavailable` (Beta) for sandbox failures on SSH hosts.